A freelance developer is about to publish an open-source starter kit in which one agent splits a big batch job among many helper agents. She is drafting the README's "Where this kit doesn't apply" list and wonders whether anything about health-data rules belongs on it.

One line does belong there. The kit is built on dynamic workflows, the beta feature of Claude Managed Agents that lets an agent write a workflow (a program that runs many agents and combines what they return) and start workflow runs, which are executions of that program. Claude Managed Agents is not eligible for HIPAA, and the status extends to all of its sub-features. Dynamic workflows and workflow runs are therefore closed to any workload that needs HIPAA eligibility. Turning off the `workflows` setting in the agent's `multiagent` block changes nothing on this point, since the remaining agent still runs on Managed Agents.